**Why an authorization server should allow any loopback port for Claude Desktop**

An authorization server that supports self-registering clients may see Claude Desktop register a redirect URI on `127.0.0.1` with an unexpected port. Starting with version 20.24353.0, the app does this when its usual port is unavailable, either because Windows has reserved it or because it is already in use. Allowing every port of `127.0.0.1` on the authorization server covers that case for sign-in to managed MCP servers. The usual port, the one that gets replaced, is `53280`.